**Our dashboard shows Claude's summarized thoughts next to each reply. Can finance use that panel to judge how expensive the reasoning was?**

No. On the Claude API, `thinking={"type": "adaptive", "display": "summarized"}` gives thinking blocks readable text, but that text is a summary and doesn't show what the thinking cost. The numbers finance needs are the token counts in the response's `usage` object. With the Python SDK:

```python
print(response.usage.output_tokens)
if details := response.usage.output_tokens_details:
    print(details.thinking_tokens)
```

Keep the summary panel for following what Claude considered, and add these counts beside it. For an agent that calls tools, total them across every request in the turn.